Every request to Claude through the Anthropic Python SDK has to answer three questions: which Claude model should respond, how long the response may get, and what conversation Claude is responding to. Those answers go into the required parameters `model`, `max_tokens` and `messages`, in that order of meaning. The function that takes them, and that sits at the center of making API requests, is `client.messages.create()`, called on a client built with `Anthropic()`.

```python
from anthropic import Anthropic

client = Anthropic()
model = "claude-haiku-4-5"

message = client.messages.create(
    model=model,
    max_tokens=1000,
    messages=[{"role": "user", "content": "What is quantum computing?"}]
)
```